Veterinary nurses at a clinic chain keep copying questions out of Slack into a separate chat window, then pasting the replies back for colleagues to read. The clinic's developer wants the help to arrive where the conversation already happens.

Claude Tag covers this. It is Claude working as a teammate in Slack. A nurse mentions Claude in a channel, and Claude posts its answer in the thread, so the question and the reply stay together in Slack.

Connecting the Slack workspace is a task done in claude.ai. If the developer later wants code to manage how Claude Tag is configured per channel or workspace, the Claude Tag API does that. That API is in beta and is open only to Claude Enterprise organizations.